**Beginner question, sorry. I keep seeing the string `managed-agents-2026-04-01` around Claude Managed Agents. Is that a model version I'm supposed to pick?**

It isn't a model. That string is a beta header value. On Claude Platform, beta headers are the opt-in mechanism for experimental features and new model capabilities before they become part of the standard API: sending the header with a request gives you access to the feature it names. This one covers Managed Agents, including vaults, which store an end user's third-party credentials so that a session can reference them by ID. Models have separate identifiers, such as `claude-sonnet-5-6`. Vaults are in beta on every model, so the header is required whichever model your agent uses.